**We're already on the older local-mode HIPAA setup. Will switching to the unified one wipe my Claude Code history?**

The move itself won't. When a Claude organization goes from the earlier (local mode) HIPAA configuration to the unified HIPAA configuration, that change doesn't delete local work.

It doesn't stop cleanup either. The cleanup that already runs on developers' computers continues after the switch. With the HIPAA configuration applied, a computer can permanently delete work that has been idle for 30 days, or for the cleanup period that an administrator or the developer set. That includes Code tab sessions, Cowork (local mode) tasks, and Claude Code transcripts and prompt history, so back up any idle work you want to keep.